**Bottom line: what's the payoff for trading and execution supposed to be?**

Anthropic's guide "The AI Investment Firm" states two outcomes of using Claude in trading and execution. For traders, cross-asset questions get same-day answers. For engineers, incidents can be diagnosed faster. The guide ties that second outcome to how the agents work: when fills or latencies look wrong, agents gather evidence from logs, tick data and configuration, then rank the likely causes. These are the outcomes as Anthropic describes them in the guide's front-office chapter on trading and execution.